Batch mode in Zoom Scribe is the asynchronous route that starts with `POST /jobs` and continues through status checks or a webhook. The Scribe skill of the partner-built Zoom plugin (anthropics/knowledge-work-plugins) recommends choosing it under three conditions: many files must be processed, transcripts can arrive later, or storage-centric workflows fit better than direct upload. The alternative is fast mode, which handles a request synchronously through `POST /transcribe`.